**Opening a role when an admin hasn't made the plugin available**

Some hiring managers use Claude Cowork where an admin manages plugins, and the recruiting skills may not be available to them yet. They can still run the new-role intake, because the prompt that asks Cowork to interview them and write a role spec works on its own. The piece they leave out is the Human Resources plugin, an optional part of setup.